A solo founder is launching a journaling app on iOS and Android with a subscription. His purchase backend is empty, and he isn't sure which pieces have to exist before others can be created.

The Project Bootstrap agent in the RevenueCat plugin for Claude Code automates full project setup from scratch. He launches it with a prompt such as "help me set up RevenueCat from scratch" and tells it two things: his platforms and his monetization model. The agent then creates apps, products, entitlements, and offerings, and it does so in the correct dependency order, which answers his question about sequence. Project Bootstrap is one of three specialized agents the plugin provides for more involved tasks.